**Q: I want to read the code that scores results in the claude-cookbooks RAG evaluation. Which files should I open?**

There are two, one for each evaluation in Anthropic's Retrieval Augmented Generation (RAG) cookbook. The test logic for the retrieval system is in `eval_retrieval.py`, and the test logic for the end-to-end system is in `eval_end_to_end.py`. Apart from that custom Python logic, Promptfoo, the tool that runs these evaluations, also offers a wide array of built-in tests. The cookbook links to Promptfoo's documentation of them at https://www.promptfoo.dev/docs/configuration/expected-outputs/deterministic.